**Who could get app preview, code review and PR automation, and how**

All users were given access, on the day of the announcement, and the only step Anthropic named was to update or download the desktop app. That access included running-app preview, review of local code changes, monitoring of pull requests (PRs) with the auto-fix and auto-merge options, and session handoff across devices. These features made up Anthropic's February 20, 2026 release for Claude Code on desktop.